**Avoiding regained access and lost files when a pause ends**

When a self-hosted Claude Managed Agents agent comes out of a pause, a still-running sandbox can get its Git and gateway access back, and a long-idle session can have `/workspace` removed shortly afterward. Both problems are handled while the agent remains paused. Shut down every sandbox under suspicion. For sessions that have exceeded the idle limit, reset their idle time first, and then send the unpause request.